Picking a different model for Claude by hand on a channel fails, yet the same edit made in Slack on a group direct message succeeds. Claude's instructions behave identically. This single exception is part of Claude Tag read-only mode, which otherwise refuses manual changes to the `model` and `instructions` settings in claude.ai and Slack while it is on. Read-only mode guards configuration managed through the Claude Tag API (beta, Claude Enterprise organizations only).